A freelance illustrator keeps her commissions in a personal task manager called Things and does much of her planning with Claude on her desktop. She wonders whether the two can be connected, so that she no longer copies notes from one window to the other.

The Claude marketplace lists an extension for this purpose, named Things (AppleScript). It is a Claude Desktop Extension, and it integrates Claude Desktop with the Things task manager. The link between the two works through AppleScript automation, which is where the second half of the name comes from. The listing describes Things as "the award-winning personal task manager."

To get it, she opens the Things (AppleScript) page in the Claude marketplace and selects "Add to Claude," which opens in a new tab.